Kwame, a data analyst who works in Python, wants to trigger a colleague's `greet` skill from a script and print only the words Claude writes back, without the surrounding message objects.

In the Python Claude Agent SDK, he passes the plugin folder through `ClaudeAgentOptions`, sends the skill's namespaced name (plugin name, colon, skill name) as the prompt, and filters what comes back:

```python
import asyncio
from claude_agent_sdk import query, ClaudeAgentOptions, AssistantMessage, TextBlock

async def main():
    async for message in query(
        prompt="/my-plugin:greet",
        options=ClaudeAgentOptions(
            plugins=[{"type": "local", "path": "./my-plugin"}]
        ),
    ):
        if isinstance(message, AssistantMessage):
            for block in message.content:
                if isinstance(block, TextBlock):
                    print(block.text)

asyncio.run(main())
```

The `async for` loop receives each message. Replies are `AssistantMessage` instances, and their `content` holds blocks; checking for `TextBlock` and printing `block.text` yields the plain text.